Suppose a Slack channel setup request in the Claude Tag API names a model that the organization isn't offered. The channel gets set up, the setting is refused, and the body looks like this:

```json
{
  "type": "error",
  "error": {
    "type": "invalid_request_error",
    "message": "settings.model: must be a model the organization is offered",
    "details": {
      "error_code": "slack_channel_set_up_settings_refused",
      "slack_channel_id": "slch_011CZkZmRt4vNq8sHbYw2KdX"
    }
  },
  "request_id": "req_018EeWyXxfu5pfWkrYcMdjWG"
}
```

The message names the setting and the reason. The specific cause code, here `slack_channel_set_up_settings_refused`, is found at `error.details.error_code`. This beta API is limited to Claude Enterprise organizations.